**Q: `/ship` in Claude Code didn't commit or push anything. Private repo. Why?**

Two cases are worth checking:

* **Someone else's pull request is open for the branch.** `/ship` itself doesn't commit or push your work.
* **An uncommitted file's name suggests a secret, such as `.env`.** In a repository that isn't public, `/ship` doesn't commit or push anything itself. It checks only file names, so look inside your files for secrets yourself.

Neither case guarantees that your commits stay local. If a watch follows, meaning Claude's ongoing work on the pull request, your unpushed commits can go up with Claude's next push. Move commits that aren't ready to another branch before you type `/ship`.